`sessions.resources` is the Managed Agents (beta) SDK namespace for session resources, and it has no `create` method. The method that adds a resource to a session is `add`. The remaining Python and TypeScript methods are `retrieve`, `update`, `list` and `delete`.

```
Python / TypeScript:  client.beta.sessions.resources.add
Go:                   client.Beta.Sessions.Resources.Add
```